Choosing the longer cache duration adds $6 USD to each million tokens written. Storing two million tokens, for example, costs $20 in the 5-minute cache and $32 in the 1-hour cache. These are the cache write prices for Claude Fable 5.2 and Claude Mythos 5.2: $10 USD per million tokens for 5 minutes and $16 USD per million tokens for 1 hour.